Gate 1 of the `inspection-to-capa` skill in Claude for Manufacturing is an announced pause after step 2, the writing of the nonconformance report (NCR). The chain states it this way: "Paused at Gate 1, after step 2. The NCR is a draft. A quality owner confirms four things before step 4 — the finding, the cited requirement, the suspect scope, and the containment plan." A missing citation can make an NCR not ready, but it is not the gate itself. Correcting the citation leaves the chain paused; the quality owner's confirmation is what releases it.